**Claude Code sometimes hands me a fix that looks right but turns out not to work. How do I get it to confirm the job is really done?**

Set up a verification loop. You supply a check that Claude can run itself, for example a test suite, a build, or a screenshot comparison. Claude then keeps iterating until that check passes, and it doesn't quit after a single attempt. For a bug fix, that could mean telling Claude which tests to run and that they have to pass. The passing check is how the session knows the work is finished, in place of accepting a result that only seems plausible.